# Admin setup: keyless Microsoft Foundry sign-in for the Claude Office add-ins

Keyless sign-in is an option of the Foundry direct path in Claude for Microsoft 365. Each user authenticates to the Foundry resource with a personal Microsoft Entra ID token rather than a shared resource key. The manifest contains no key, and a user who connects this way has no key stored on the device. Setup has three parts.

**1. Prepare the Entra app registration.** Use the registration that Claude Desktop's in-app Foundry sign-in uses (`inferenceFoundryClientId`). Add the Azure Cognitive Services delegated permission `user_impersonation`, grant admin consent, and register the add-in's redirect URI.

**2. Assign the role, after reviewing it.** The users or groups who will sign in need the Cognitive Services User role on the Foundry resource. The add-in uses the role for one purpose, sending requests to your Claude deployments, but Azure grants more. Holders can list the resource's API keys, and an API key gives full access to the resource. They can also use every other data action, such as reading agent threads and messages or reading connection credentials. Read the role's entry in Microsoft's list of built-in AI roles before you assign it.

**3. Add the parameters to the manifest URL.** Leave `azure_api_key` out.

| Parameter | Value |
| - | - |
| `azure_resource_name` | The Foundry resource name |
| `entra_sso` | `1` |
| `graph_client_id` | The application (client) ID of the Entra app registration |
| `entra_scope` | `https://cognitiveservices.azure.com/.default` |
| `gateway_auth_source` | `entra` |

Once `gateway_auth_source=entra` is set, the add-in ignores any `azure_api_key` that it receives, because the setting records the administrator's choice of keyless sign-in.